A freshly created Claude Tag bundle has no effect anywhere in Slack until an admin gives it a place, and there are two starting points. From a workspace or channel, open its page through the **Channels** tab, click **Add** under **Claude's access**, and choose **Bundle**. From the bundle's own page, turn on the **Slack** row to cover all workspaces and channels, turn on one workspace's row, or use **Add place** for a channel, and finish with **Save changes**. Those controls sit under the heading **Where it applies**.